**Minimum OAuth scopes for Zoom MCP in the Zoom plugin?**

There are five, according to the Zoom plugin's zoom-mcp runbook, which gives them as the minimum Zoom MCP scopes for its guide. `ai_companion:read:search` allows search across Zoom Meeting, Zoom Chat and Zoom Doc. `meeting:read:search` lets you search and view meetings, and `meeting:read:assets` lets you view a meeting's assets. For recordings, `cloud_recording:read:list_user_recordings` lists all cloud recordings for a user, while `cloud_recording:read:content` is the scope for reading recording content.

The runbook lists the Zoom Docs MCP scopes separately, and Whiteboard has its own scope set.